"Organization id" looks obvious to a developer at a furniture-design visualizer, so he fills the field with the identifier from his company's AWS Organizations page. He has chosen the wrong organization.

In the Amazon S3 CloudFormation template for Enterprise Frontier Safeguards (EFS) on Claude Platform, `OrganizationId` means the Anthropic organization id, entered exactly as it was given. It has 1 to 128 characters drawn from lower-case letters, digits, ".", "_" and "-", and it starts and ends with a letter or digit. A lower-case hyphenated UUID fits that pattern.

The value matters because the template's IAM roles, which Anthropic assumes to work with the bucket, require an external id on every assume-role call, and that external id is made from `OrganizationId`. With any other value, Anthropic cannot use the roles. He should deploy the file that the Claude Console gives, with the Anthropic id.